A bookkeeper who handles accounts for a two-lawyer firm is closing out the month. One open question is how much the firm currently owes its answering service, Answering Service Care, and where the payment should be made.

The Answering Service Care plugin, which Answering Service Care makes and lists in the Claude plugin marketplace on claude.com, addresses both parts. Its listing says users can "see your balance with a secure link to pay in the Client Portal." The bookkeeper can therefore use the plugin to look up the outstanding balance, and the plugin supplies a secure link for paying it. As the listing describes it, the payment itself happens in the Client Portal, which she reaches by following that link.